**Our ops team prefers env vars over code changes. Which Anthropic SDK tracing settings can they control, and which stay with the developers?**

The Anthropic SDK's OpenTelemetry options determine what goes into spans and where spans are sent. You can set an option in code or, if it has one, with its environment variable, and four of them have one:

- Content mode: `ANTHROPIC_OPEN_TELEMETRY_TRACES_CONTENT_MODE`
- Content limit per span: `ANTHROPIC_OPEN_TELEMETRY_TRACES_MAX_CONTENT_BYTES`
- Propagation of trace headers: `ANTHROPIC_OPEN_TELEMETRY_PROPAGATION`
- On/off switch for spans: `ANTHROPIC_OPEN_TELEMETRY`

No variable is listed for `conversation_id` or `tracer_provider` (Python names), so developers set those two in code.

Warn both teams about one interaction. When code passes `open_telemetry` to the client, it overrides that option's environment variables as a whole, and any nested key left out falls back to its default.